**Q: Our Claude Code settings and agent definitions have `Task(...)` entries from back when the `Task` tool launched subagents. I hear that tool has a new name. Are those entries dead now?**

They still work. The `Task` tool that started subagents is now called the Agent tool in Claude Code, and `Task(...)` in settings and agent definitions continues to function, so the rename doesn't force you to edit those files. A subagent, for anyone on your team who is new to the term, is a specialized assistant that runs in its own context window, works on a delegated task and returns a summary to the main conversation. When you search the Claude Code docs for this tool, use "Agent tool."